# Three credentials compared: what each can do to Workload Identity Federation resources

Claude Platform's Admin API manages Workload Identity Federation (WIF) through three resource types: service accounts (non-human identities), federation issuers (registered OIDC identity providers) and federation rules (which let an issuer's JWTs mint tokens that act as a service account). What a caller can do depends on the credential it presents.

| Operation | Admin API key | Interactive `org:admin` token | Federated `org:admin` token |
| --- | --- | --- | --- |
| Read service accounts, issuers or rules | No | Yes | Yes |
| Create or modify a `workspace:developer` or `workspace:inference` rule | No | Yes | Yes |
| Create or modify a rule with any other scope | No | No | No |
| Set `organization_role` to `admin` on a service account | No | Yes | No |

**Admin API key.** The WIF endpoints reject it for reads as well as writes. An OAuth bearer token carrying `org:admin` is required.

**Interactive token.** It comes from your own login, for example `ant auth login --profile admin --admin`, and acts as a user.

**Federated token.** It acts as a service account. It cannot assign the `admin` role to a new account or an existing one, even when that account is already `admin`. It also cannot invite, change or remove the organization's admins.

The third row has no "Yes" because both token types are OAuth-authenticated. A rule scoped `org:admin` or `workspace:manage_tunnels` is created and changed in the Claude Console. An `org:admin` rule has a further condition: the service account it targets must have `organization_role` set to `admin`, which takes an interactive token or the Console.